`SDKControlInterruptResponse` is the interrupt receipt in the TypeScript Agent SDK: the value that `interrupt()` resolves with. It comes from a CLI that advertises the `interrupt_receipt_v1` capability in `SDKSystemMessage.capabilities`, and it requires Claude Code v2.1.205 or later. Earlier CLIs reply to the interrupt with an empty success payload, which makes `interrupt()` resolve to `undefined`.

```typescript
type SDKControlInterruptResponse = {
  still_queued: string[];
  cancelled?: string[];
};
```